Skill and plugin security scanning for Claude Enterprise plans, which checks third-party skills and plugins for malicious content, was in beta and off by default when Anthropic announced it on August 6, 2026. The announcement named three places where the scanning applied: Claude, Claude Cowork, and Enterprise plugin marketplaces.